**In the Anthropic Terraform provider, how can I tell where a Claude Tag Slack channel gets its model setting from?**

Look at `items.sources.model` in the `anthropic_beta_claude_tag_slack_channels` data source. Each listed channel has a `sources` object that records, for every setting, the settings level its value in `settings` comes from, and `model` is the member that covers the channel's model. It is read-only and has six nested attributes, one per level: `default`, `slack_channel`, `slack_default`, `slack_grid_channel`, `slack_parent_channel` and `slack_workspace`. Set `include_inherited` to `true` if you want `settings` to show what applies once the levels above the channel are counted. In that mode every member of `sources` names the level a value comes from. The provider is in public beta, so breaking changes may require configuration updates.